**Tools of `BetaAbstractComputerToolset20260801`**

`BetaAbstractComputerToolset20260801`, the beta computer toolset base class in the Anthropic TypeScript SDK, lets a subclass override these tools: `key`, `hold_key`, `type`, `cursor_position`, `mouse_move`, `left_mouse_down`, `left_mouse_up`, `left_click`, `left_click_drag`, `right_click`, `middle_click`, `double_click`, `triple_click`, `scroll`, `wait`, `screenshot` and `zoom`. The method for `type` is named `type_`. A tool's `input` is what the model sent, typed as `BetaComputer<Tool>Input` from `@anthropic-ai/sdk/resources/beta`, and that type's doc comment is the tool's contract.

```ts
protected override async type_(ctx: BetaToolsetCallContext, input: BetaComputerTypeInput) {
  await this.backend.type(input.text);
}
```